A teacher-turned-developer is building a coding tutor that repairs students' broken Python scripts. Her prototype suggests a corrected version in chat, and the student has to copy it into a file and run it to learn whether the fix worked.

Two Anthropic-provided tools on Claude Platform work well together here. The text editor tool views and modifies text files, and the bash tool lets Claude request shell commands. Claude changes the script with the text editor tool, then asks for the command that runs it through the bash tool, for example `pytest && coverage report`.

Her application executes that command in its own bash session and returns the output in a `tool_result` block, so Claude can see whether the tests pass. The bash entry in `tools` is `{"type": "bash_20250124", "name": "bash"}`. Commands count as untrusted input and should run inside a container or virtual machine.